**How one edited description invalidates a conversation's thinking**

Rewording just one sentence of a tool's description mid-conversation invalidates the thinking already produced by a Claude model with preserved thinking, for example Claude Sonnet 5.6 or Claude Haiku 5.5. The same happens when a definition is added or dropped, unless the tool is a deferred one. The cause is position: tool definitions precede every piece of thinking in the conversation. For that reason, each Claude API request in the conversation repeats an identical `tools` value.